**Choosing a specific profile over other credentials in Rust**

A machine may have both workload identity variables and an active profile, while a program needs one particular profile. The Anthropic Rust SDK handles this by letting a profile chosen by name win over both, provided `ANTHROPIC_API_KEY` and `ANTHROPIC_AUTH_TOKEN` are unset so that the credential search runs. The name goes in the environment variable `ANTHROPIC_PROFILE`, which the search checks first. An unusable named profile shows up immediately: the builder's `build` method returns the error `ConfigError::Credentials`, from the SDK's `error` module.